The skill `mcp-oauth-connection-review` plans or reviews an MCP OAuth authorization flow. It is part of MCP Connections - Automations.app, a Claude marketplace plugin by Automations.app. The work uses resource metadata and authorization-server metadata, issuer/resource binding, PKCE and explicit account selection, whether the flow is being planned or is being reviewed.